**A teammate says a "crop tool" just shrinks uploads so they're smaller. True?**

*We're adding one to a Claude Fable 5.1 app that answers questions about engineering drawings.*

No, its purpose is closer inspection. The crop tool recommended for Claude Fable 5.1 vision work takes a chosen region of an image and returns that region cropped and enlarged. With the magnified area in front of it, the model can examine specific details in more depth, such as one corner of a drawing or the legend of a dense chart. You can start from an existing implementation: the crop tool recipe at https://platform.claude.com/cookbook/multimodal-crop-tool contains a working definition. The tool helps by itself, although an agent with a container holding the raw images gives the full benefit.